Kay Zhu, co-founder and CTO of the all-in-one AI workspace Genspark, chose Claude for its reasoning capabilities. He contrasted it with the alternatives on Anthropic's Problem Solvers page: "With every other model, we had to predefine every step. Anthropic's model changed everything about how we build." The comparison is Zhu's own and does not specify a model version.